**Q: Minimum input for the Claude Tag Bundle lookup in Terraform? Just the `capp_` ID?**

That's right. In the Anthropic Terraform provider, the `anthropic_beta_claude_tag_bundle` data source has a single required argument, `bundle_id`. It is a String holding the identifier of the Bundle (a named set of access Claude can use in Slack), and that identifier starts with `capp_`.

```hcl
data "anthropic_beta_claude_tag_bundle" "example" {
  bundle_id = "capp_..."
}
```

The data source also has a read-only `id` attribute, which holds the same `capp_` identifier. The one other argument you can set, `betas`, is optional, so the block above is complete once the placeholder is replaced with a real identifier.